Checking that Claude Code's desktop alerts work means putting Claude in a state where it waits for your permission. Pressing `Shift+Tab` until `⏸ manual mode on` shows in the status bar prepares for this. Give Claude a request that needs permission and move away from the terminal. The desktop notification that you should then receive comes from your `Notification` hook.